Looking up records in Infor and changing them from Claude rely on two different tools. Changes go through Infor's own plugin, which Infor was also releasing according to Anthropic's announcement of November 12, 2026. Lookups, for example a buyer or planner checking purchase orders and stock, go through the Infor connector that is included in Anthropic's Claude for Manufacturing plugin.